Short product blurbs for an online plant shop hardly need deliberation, so a developer tries to switch Claude's reasoning off on Claude Opus 5.6. He sends `thinking: { type: "disabled" }` and gets a 400. Lowering the effort level gives the same error.

On Claude Opus 5.6, Claude Sonnet 5.6, and Claude Opus 5.5, thinking is always on in the Claude API. `{ type: "disabled" }` returns a 400 at every effort level, and so does a thinking budget. Omitting `thinking` is equivalent to sending `{ type: "adaptive" }`. The available control is depth, set through `output_config.effort`. In the TypeScript SDK he drops the `thinking` field and picks a low effort:

```typescript
const response = await client.messages.create({
  model: "claude-opus-5-6",
  max_tokens: 16000,
  output_config: { effort: "low" },
  messages: [{ role: "user", content: "Write a blurb for a fern." }],
});
```